Reviewing a contractor's pull request, a team lead at a bicycle rental startup wants a checklist of the calls for setting up a Zoom support service, signing in, signing out and getting its screen. He has never worked with Zoom Contact Center himself.

The iOS reference map in the partner-built Zoom plugin, a Claude plugin in Anthropic's knowledge-work-plugins repository, groups these calls as the service lifecycle methods of the Zoom Contact Center iOS SDK. It lists four, in this order:

- `initializeWithItem`
- `login`
- `logout`
- `fetchUI`

The map keeps them apart from interface methods such as `sharedInstance` and `chatService`. He searches the contractor's changes for each of the four names and notes where each one appears. Since the map lists names without parameters, he reads the full declarations in the SDK headers packaged in the iOS SDK zip.